Three words are off limits when a plant's overnight dashboard cannot be published for lack of the `Artifact` or `ArtifactData` tools: "updated," "scheduled" and "shared." The fallback, which applies to unattended runs too, has Claude put the page in the conversation, add the placement line telling the user to save it over yesterday's, and state "the dashboard was not updated." The record for that production day stays in the structured output with a not-stored marking. These instructions come from the `morning-plant-pulse` skill of the Claude for Manufacturing plugin.